**The cost hill-climb lever order**

A cost hill-climb is the form of the `/claude-api hillclimb` loop used when reducing a Claude app's cost is the goal itself, rather than a spending ceiling on the loop. It searches levers in this order:

1. Caching health
2. Prompt audit
3. A model × effort staircase walk
4. Prompt climb on the frozen model
5. A down-left re-probe
6. A registered joint confirm

It also applies pre-registered adoption gates and stopping rules specific to cost.